**Create or update for changing a memory?**

*Existing memory in a Managed Agents store, need to change its text. Which method, and do I target it by path?*

Use `update`, and target the memory by its `mem_...` ID. In Claude Managed Agents memory stores (public beta), the two write methods are addressed differently: `memories.create` takes a path and is meant for a new location, while `memories.update` mutates a memory that already exists. An update can change `content`, `path`, or both together. In the Python SDK:

```python
client.beta.memory_stores.memories.update(
    mem.id,
    memory_store_id=store.id,
    content="Always use 2-space indentation.",
)
```

The `path` argument on `update` is a new value to assign, which renames the memory. It does not select which memory gets changed.